Where CAIS held none of its education content, known as CAIS IQ, its assistant CAISey has replied that its material doesn't cover the interval fund question used in onboarding. When CAISey gives that reply, Claude has no example to show the new advisor. Anthropic's Claude for Financial Advisors plugin records both the past behavior and the rule in `providers/cais/new-advisor-example.md`.